**Q: What does the grader actually output in the Claude Cookbook RAG guide's end-to-end eval?**

In the Claude Cookbook guide "Retrieval augmented generation" (published July 2, 2024), a judge model compares two texts for every test question: the Generated Answer from the RAG pipeline and a reference called the Correct Answer. The judge replies in XML. A `<content>` element holds an `<explanation>` with its reasoning and an `<is_correct>` value of `true` or `false`:

```xml
<content>
<explanation>The Generated Answer is correct. ...</explanation>
<is_correct>true</is_correct>
</content>
```

The verdict is binary, so each answer counts as either right or wrong. In the recorded run, Claude 3.5 Sonnet was the judge and Claude 3 Haiku generated the answers.